Hook events in Inference hooks number three, and the request body's top-level `type` field names the one being sent: `"prompt"`, `"tool_call"`, or `"file"`. Each request body is called a frame. A Claude Enterprise organization (the only kind with this feature) may receive some frames and not others, so its AI security server shouldn't count on seeing all three. The server should also handle a `type` value it doesn't recognize gracefully.